A release engineer, Anders, runs Claude Code overnight on a Windows build machine with approval prompts skipped, because nobody is awake to answer them. After an update, his morning log showed several steps denied. When he reran the job at his desk, some steps prompted him instead.

Anders uses bypass permissions mode. Claude Code 2.1.326 (November 16, 2026) changed some tool calls in that mode to ask for approval, or to be denied where no one can be asked, as in his overnight run. In the same release the PowerShell tool began asking about some more commands even in bypass permissions mode, and refusing some of them.

Bypass permissions mode therefore does not let every call through. Anders should plan for denials in unattended jobs and run the job attended to see which steps prompt.